To get a release agent on `claude-opus-5-6` that can request a deploy of a Git branch to staging, a Python program describes the deploy as a custom tool and supplies it in the `tools` list at creation time. In Claude Managed Agents, a beta product, the method for this is `client.beta.agents.create`, and reading `agent.id` afterward gives the ID to keep.

```python
from anthropic import Anthropic

client = Anthropic()

deploy_tool = {
    "type": "custom",
    "name": "deploy",
    "description": "Deploy a Git branch to staging",
    "input_schema": {
        "type": "object",
        "properties": {"branch": {"type": "string", "description": "Branch name"}},
        "required": ["branch"],
    },
}

agent = client.beta.agents.create(
    name="Release Agent",
    model="claude-opus-5-6",
    tools=[deploy_tool],
)
print(agent.id)
```